Yusuf is drafting a rollout plan to move his department's Claude Code cloud tasks onto company servers so they can use an internal build toolchain. Reviewing the organization's existing setup, he sees that Zero Data Retention is already enabled on its Enterprise plan.

That setting ends the plan as written. Claude Code self-hosted environments, which execute cloud sessions on infrastructure the organization operates, are unavailable for organizations with Zero Data Retention enabled. They are equally unavailable for organizations with the HIPAA configuration applied. Either one alone rules the feature out.

The check belongs at the start of planning, before anyone builds a runner image or reserves hosts. The plan tier doesn't override it: self-hosted environments are in public beta for Team and Enterprise organizations, and an organization on one of those plans is still excluded when either condition applies.